Twenty-one tools, sorted by name under six prefixes, make up the tool list of a property data integration for Claude. Names such as `at-get_property_roof_age`, `clip-find_property_by_address`, `hazard-get_flood_risk`, `pd-get_property_characteristics`, `pr-get_market_trends` and `pv-get_property_value` show one example of each prefix: `at-`, `clip-`, `hazard-`, `pd-`, `pr-` and `pv-`. All of them belong to Cotality's MCP server, as listed in the Claude marketplace.